Where do the settings and tokens go after an OAuth sign-in with Anthropic's `ant` CLI? Running `ant auth login` writes tokens to `credentials/<profile>.json` and settings to `configs/<profile>.json`. Both paths are relative to a config directory, which Windows users find at `%APPDATA%\Anthropic` by default and Linux or macOS users at `~/.config/anthropic/`. The environment variable that sets this location is `ANTHROPIC_CONFIG_DIR`.